**Q: I'm looking through Anthropic's agent-sdk-workshop repo. What do you actually build in the customer-support breakout?**

You build a tier-1 support agent, meaning the first line of support that sees incoming tickets. The agent has three jobs: it triages the tickets in a queue, searches a knowledge base for documented fixes, and then either resolves each ticket itself or escalates it. The exercise centers on that last choice. A working agent is not enough on its own; the goal is an agent that shows good judgment about which tickets it should close and which it should pass on. The breakout supplies mock data and four open tickets of different kinds so that you can watch those decisions being made.